Picking the wrong purpose while linking an AWS account or a Google Cloud project costs you a support request, since only with Anthropic support's help can the answer be changed later. It can also shut out certain access levels, which function only for accounts declared as serving you or your team. The setting in question is the account-use answer in Anthropic's Verification Portal, where that declaration is **Internal use** and the alternative is **Customer use**.